A support team lead at an online furniture shop, Andre, finds that a stored document of return-policy answers reads differently than it did last week. He wants to know when it changed and who changed it.

The `anthropic_beta_memory` data source in the Anthropic Terraform provider (public beta) answers the first part directly. For a memory, a text document in a memory store, `created_at` gives when it was created and `updated_at` gives when it was last changed, both in RFC 3339 format. For the author, Andre takes one more step. The attribute `memory_version_id` references the memory version (`memver_...`) that holds the current content, and the `created_by` field on that version shows who made the change. He reads `updated_at` for the time, then looks up that version for the person.